**On by default, but people may opt out**

Henrik manages the computers at an architecture studio that uses Claude Desktop on 3P. He wants a meeting-notes plugin waiting for everyone on day one, yet a few senior designers dislike extra tools, and he doesn't want it creeping back after they remove it.

The plugin lives in `org-plugins/`, the system-wide folder from which Claude Desktop loads organization plugins. Henrik sets `installationPreference` to `"auto_install"` in its manifest, `.claude-plugin/plugin.json`:

```json
{
  "name": "meeting-notes",
  "version": "1.0.0",
  "description": "Meeting notes helper",
  "installationPreference": "auto_install"
}
```

With this value, the plugin installs automatically, and if a user uninstalls it, it stays uninstalled. That matches both halves of his wish. He avoids `"required"`, which would hide **Uninstall** and reinstall a removed copy. The setting takes effect at the next sync, which happens at launch or when a session starts.